**Did anyone at Perplexity say what they actually liked about Claude's answers?**

Aarash Heydari, an infrastructure engineer at Perplexity, did so in Anthropic's customer story about the company, which covered Perplexity's use of Claude 3.5 Sonnet, Claude 3 Opus and Claude 3 Haiku. He said: "Claude has consistently demonstrated a remarkable capacity for reasoning and provides well-balanced answers." He also spoke for the people using the answer engine: "Our users like the tone in which Claude delivers responses." His praise thus named three things: reasoning ability, balance in the answers, and a tone that Perplexity's users liked.